**Code review question. A colleague marked our deploy scripts directory under `read_only_roots` and called it protected. Can a shell command from the agent still overwrite those scripts?**

Yes. In a self-hosted Claude Managed Agents sandbox, where tools execute on infrastructure you control, the path rules of the SDK's `AgentToolContext` cover five tools: `read`, `write`, `edit`, `glob` and `grep`. Those five stay within the working directory plus `allowed_roots`, and `write` and `edit` refuse anything under `read_only_roots`.

The `bash` tool is outside this guardrail altogether. Neither list applies to it, so a redirect or `mv` issued through `bash` is not checked against `read_only_roots`, and a path missing from `allowed_roots` is no barrier to it either. The setting stops `write` and `edit` from touching your scripts, and it does nothing about shell commands.